**Containing an agent that may have leaked a key**

During an incident on Claude Models on Google Cloud (Anthropic managed), cutting Google Cloud access leaves a Claude Managed Agents (beta) agent running. Whatever it has already done or sent cannot be reversed by an interrupt, but further activity can be stopped. Send `user.interrupt` alone, then pause or archive the deployment if a schedule launches the agent. Rotate the suspect key with its issuing service. Open workflow runs survive the interrupt, so ask the agent in a `user.message` to stop them. Archiving, which keeps the history, and deleting both become possible only after the session stops running, so wait for `idle`.